`stop_reason: "refusal"` marks a Claude Messages API response as a refusal. A response with that value has an extra field in addition to the usual ones such as `content` and `usage`: the `stop_details` object, which identifies the policy category that triggered the refusal. This holds on every model that the Messages API serves.